**`hookSpecificOutput.additionalContext` in Claude Code Stop hooks**

`hookSpecificOutput.additionalContext` is an output field through which a Claude Code `Stop` hook gives Claude non-error feedback. Use it to hand Claude one more instruction before it stops, such as running the tests. Claude keeps working and receives the text.

```json
{
  "hookSpecificOutput": {
    "hookEventName": "Stop",
    "additionalContext": "Please run the test suite before finishing"
  }
}
```

With this output, the terminal transcript shows `Stop hook says: Please run the test suite before finishing`.